**Worked example: keeping a /my-voice skill current in Claude Cowork**

Dana spent about 10 minutes on the Claude Academy use case "Write in my voice," so Claude Cowork now holds a profile of her writing in a custom skill named /my-voice. Claude drafts an internal email, and she rewrites its opening, one word, its order and its sign-off. She sends those edits back:

```
Update /my-voice with what I just changed in that draft: I never open with "Hope you're well," I use "folks" not "team," I lead with the ask before the context, and I sign off with just my first initial on internal mail. Save those as rules in the skill and add this edited draft to the examples so future drafts match it.
```

The prompt gives the skill four named rules and one new example.

Because her writing shifts as her role does, she also wants a recurring refresh. She could open Scheduled in the sidebar, but she asks Claude directly:

```
Set up a scheduled task for every Sunday at 6pm: re-read my sent mail and Slack from the last 90 days, update the /my-voice profile with anything new, and keep every rule I've added manually intact.
```

Each run merges new patterns into the skill and preserves her hand-added rules, including the four above.

Later, her EA begins drafting on her behalf, so Dana shares her version of /my-voice with him. A teammate who asks for a copy would be getting Dana's voice, since the skill is personal by design, so the teammate builds their own the same way.